A junior associate, Kenji, sees a risk flag and a short characterization of a court decision in an AI-generated analysis. He considers writing in his memo that this is how the AI company itself reads the law.

That would misstate what Claude for Legal offers. The README of the anthropics/claude-for-legal repository says, "These plugins do not represent Anthropic's legal positions." It describes the plugins as tools that help lawyers analyze issues. Where a skill includes a checklist item, a suggested framework, a risk flag, or a characterization of case law or regulatory guidance, that material is an aid to the reviewing attorney's own analysis and is not a statement of Anthropic's view of the law. Kenji can treat the flag as a prompt for his own research, without attributing the position to Anthropic.